**Writing an on-call runbook. One step is "halt a work item that's already been claimed" in our self-hosted Claude Managed Agents environment. Is that a `DELETE` on the item?**

It is a `POST` to a `stop` path, not a `DELETE`. The operation is called StopWork, and it applies to claimed work items in self-hosted environments of Claude Managed Agents (beta). Your runbook needs two identifiers: the environment's ID and the work item's ID.

```
POST /v1/environments/{environment_id}/work/{work_id}/stop
x-api-key: <your API key>
anthropic-version: 2026-10-21
anthropic-beta: managed-agents-2026-04-01
```

Send the API key in the `x-api-key` header. Anyone running the step from a Python or TypeScript script can call `client.beta.environments.work.stop`, which has the same name in both SDKs and sets the beta header automatically.